**Five green ticks from one response**

A developer at a chain of veterinary clinics builds a lost-phone form for practice managers. When her call to log the employee out of Claude succeeds, the form ticks five boxes at once, including "alerts stopped" and "remembered browsers forgotten."

Her call is `POST /v1/organizations/users/{user_id}/sign_out`, the beta Admin API endpoint for Claude Enterprise that signs a member out on every browser and device. It needs the `write:members` scope and the header `anthropic-beta: admin-user-sign-out-2026-10-08`.

A 200 tells her the sign-out completed. It says nothing certain about two further steps that the request performs: removing the person's push-notification registrations, and clearing the record of browsers where the person chose to skip two-step verification. The form should show those two boxes as "requested" and keep the ticks for sessions, trusted devices, and this organization's OAuth tokens.